The basic tool use round trip with the Messages API has three steps. First, Claude calls a tool that the developer defined. Second, the developer's code runs that tool. Third, the result returns to Claude. The Claude Academy course "Tool use with the Messages API" treats this round trip as a starting assumption: it expects the three steps to work in the learner's code already, and it does not teach how to build them.